# How to run Binder Gauntlet on a Kubernetes or Slurm cluster

The Binder Gauntlet guide, in Anthropic's anthropics/life-sciences repository, describes two ways to design miniprotein binders with Claude Code. Route A uses one GPU machine; Route B submits the GPU steps as batch jobs on your cluster. Finish Route A once before you try Route B.

**Before starting.** Run Claude Code somewhere that `kubectl` works with a context for your cluster, or on a login node where `sbatch` runs. The image or environment described in `cluster/README.md` has to be in place.

1. **Install the skill** and select the model as in Route A:

   ```
   /plugin marketplace add anthropics/life-sciences
   /plugin install binder-gauntlet@life-sciences
   ```

2. **Prepare the working folder.** Allow 15 to 30 minutes the first time, most of it spent learning what your cluster calls its GPUs. Follow Route A's folder setup, then fill in the Kubernetes or Slurm block of `TOOLS.md`, the file that says where GPU work runs and how to call each tool. On Slurm, use the shared filesystem. Ask Claude to read that block, set up the work volume (Kubernetes only), submit one short test job printing `nvidia-smi` and each tool's version, show the result and stop. Go on only after the job has run on a GPU node and every tool has responded.

3. **Send the Route A design brief without edits**, since `TOOLS.md` already directs the GPU work. Add "follow the rules in binder-gauntlet/cluster/README.md". Expect nearer two hours, because each step waits to schedule. The guide says Claude copies tables and selected models from the work volume back to the working folder while the run progresses.

4. **Clean up** by asking Claude to remove what it created for the run. Per the guide, it removes by name only the objects that carry this run's labels, and the volume stays until you say otherwise.